**When tools reached Bedrock, Vertex and streaming in anthropic-sdk-typescript**

Developers using Anthropic's TypeScript SDK with Bedrock, with Vertex or with streaming received tools support on 2024-05-30. On the same date tool use left beta, became available on third-party platforms, and `Raw`-prefixed aliases for the stream event types were added. All of this shipped in version 0.22.0. The beta stage had begun on 2024-04-04 with version 0.20.0.